A test set of 500 pull requests, mixing synthetic and real-world examples with known bugs that were hard even for experienced engineers to spot, was how Graphite evaluated leading AI models for its code reviewer. Only one met the company's standards for code review, Anthropic's case study on Graphite reports, and it was Claude. Graphite's Lead AI Engineer, Alyssa Baum, said Claude was especially good at understanding code.